**Q: Our owner turned on External sharing for Claude Team, yet a contractor can't open my "Share & copy link" URL. One colleague can't either. Why?**

A Claude chat artifact shared with "Share & copy link" on a Team or Enterprise plan opens only for users in your organization, signed in with their Team or Enterprise account. People outside the organization can't open that kind of link, and turning on External sharing doesn't change this. If the contractor isn't in your organization, that explains the first failure.

For your colleague, check two things: which account they're signed in with, and whether the artifact was made in a project. If it was, viewers also need access to that project.